**A model that completes documents but does not help**

There is a point in an AI model's training when it can complete a document yet has no notion of being helpful to a user. At that point, what it has practiced is prediction: working out "what comes next," across an enormous quantity of data. Claude Academy, in the lesson "How AI Gets Its Character," describes the result as a document completer, and the training stage that produces it is called pretraining.